**`org_compliance_api_settings_updated`**

The `org_compliance_api_settings_updated` activity (`OrgComplianceAPISettingsUpdated`) appears in the Claude API's compliance activities feed, `GET /v1/compliance/activities`, when an organization's compliance API settings are updated. It has two optional fields, each a boolean or null:

- `compliance_api_enabled`: whether the compliance API is enabled for the organization after the change.
- `compliance_api_logging_enabled`: whether compliance activity logging is enabled for the organization after the change.